**Running profile creation a second time**

If the code that sets up a Linked billing customer runs twice, you end up with two user profiles, the records that represent customers in your organization. Repeating your own customer ID doesn't merge them. The safe pattern for this Claude Platform OAuth beta feature is one create call per profile, with the returned `id` (a value like `uprof_01HV9Z`) stored alongside the customer's record. The field holding your ID, `reference_id`, offers no protection against duplicates.